Bich Ngoc Mensah runs infrastructure for an e-learning company and has been handed a Zoom Cobrowse integration to deploy. She asks what the servers and browsers must permit before it goes live.

The Zoom plugin's Cobrowse runbook, in the anthropics/knowledge-work-plugins repository, lists three browser and security constraints. First, HTTPS is required, with an exception for loopback or local development. Second, the site's CSP (Content Security Policy) and CORS (cross-origin resource sharing) settings must allow Zoom domains. Third, third-party cookie and privacy settings can affect reconnect behavior.

For Bich Ngoc, that means serving the deployed pages over HTTPS even though the developers' local setup ran without it, and reviewing CSP and CORS for Zoom domains. If users later report trouble reconnecting, cookie and privacy settings are worth examining.